Looking at a traffic dashboard grouped by URL path, a developer on a film-festival scheduling agent notices calls to three different Claude routes. A colleague guesses that only the conversation route has data rules and that the setup routes are treated differently.

All three belong to Claude Managed Agents (beta, header `managed-agents-2026-04-01`), and its data handling terms apply to each:

```
/v1/agents
/v1/sessions
/v1/environments
```

The terms have two parts. These endpoints are not eligible for HIPAA, a status covering every Managed Agents sub-feature. They are also not eligible for zero data retention (ZDR), except for self-hosted Managed Agents under Legacy ZDR.

So the dashboard can label the three paths identically. One detail is specific to sessions: they are stateful resources, and their transcripts persist until the developer deletes them.